After an evening spent writing lesson-plan instructions and gathering worksheet templates for Claude, a high school teacher wants a last check before uploading them. He renamed some files along the way and isn't sure everything still lines up.

What he has built is a custom skill, a folder centered on a skill.md file. Four checks come before uploading it to Claude:

1. Review skill.md for clarity.
2. Check that the description, the metadata field saying what the skill does and when to use it, accurately reflects when Claude should use the skill.
3. Verify that all referenced files exist in the correct locations.
4. Test with example prompts to ensure Claude invokes the skill appropriately.

The third check catches his renamed worksheets. Skills require code execution to be enabled and are available on Free, Pro, Max, Ultra, Team and Enterprise plans.